**I'm porting our usage-report script from the Claude API to AWS. Apart from the URL and signing, is there any header I'd miss?**

One: `anthropic-workspace-id`. The Claude Platform on AWS example request to the beta Get Token Usage By Dimension endpoint (`GET /v1/organizations/analytics/usage`) includes it, filled from an environment variable:

```bash
-H "anthropic-workspace-id: $ANTHROPIC_AWS_WORKSPACE_ID"
```

Neither the Claude API example nor the Google Cloud (Anthropic managed) example sends that header, so a script copied from either one won't have it. On AWS it sits alongside the SigV4 options and the `x-amz-security-token` header. The other two headers, `anthropic-version: 2026-10-21` and `anthropic-beta: analytics-usage-cost-2026-08-24`, carry over from your existing script unchanged.